**I printed the events from a Claude stream in Java and got whole objects rather than words. How many layers down is the actual string?**

Three calls down. In the Anthropic Java SDK, each item in the stream is a `RawMessageStreamEvent`. Call `event.contentBlockDelta()` on it to get the delta event (a delta is an incremental piece of the content). From that delta event, call `delta().text()` to get the text delta. Finally, `textDelta.text()` returns the string itself.

```java
streamResponse.stream()
    .flatMap(event -> event.contentBlockDelta().stream())
    .flatMap(deltaEvent -> deltaEvent.delta().text().stream())
    .forEach(textDelta -> System.out.print(textDelta.text()));
```

The two `flatMap` steps leave only the text deltas for `forEach` to print. This suits live display. For the finished message, don't join these strings yourself: put `.peek(accumulator::accumulate)` with a `MessageAccumulator` ahead of the first `flatMap`.